**`helpers/beta/toolsets` and `resources/beta`: two import paths**

`@anthropic-ai/sdk/helpers/beta/toolsets` exports the machinery of the beta computer toolset in Anthropic's TypeScript SDK: the base class, `ToolError`, the options and context types, and the result types. `@anthropic-ai/sdk/resources/beta` exports the types describing each tool's input. Python splits things similarly, with input types in `anthropic.types.beta` and `ToolError` in `anthropic.tools`.

```typescript
import {
  BetaAbstractComputerToolset20260801,
  ToolError,
  type BetaComputerCursorPositionResult,
  type BetaComputerToolsetOptions,
  type BetaScreenshotResult,
  type BetaToolsetCallContext
} from "@anthropic-ai/sdk/helpers/beta/toolsets";
import type {
  BetaComputerCursorPositionInput,
  BetaComputerKeyInput,
  BetaComputerLeftClickInput,
  BetaComputerScreenshotInput,
  BetaComputerTypeInput
} from "@anthropic-ai/sdk/resources/beta";
```